**So I can submit my application right in the Claude chat with the Snagajob plugin, correct?**

No, applying happens on Snagajob itself. What the Snagajob plugin for Claude brings into the conversation is the information you need to decide: job details, pay, hours, shift information and details about the employer. You might compare the pay and shifts of two openings in the chat and settle on one. When you're ready to apply, you head over to Snagajob, and the plugin's marketplace listing says you can jump there "to apply in seconds." Reading about a job stays in Claude, while the application step takes you out to Snagajob.